**Saved environment entries: use, edit, remove (Claude Desktop, Code tab)**

Each saved environment, a record of where Claude Code runs, has an entry in the Code tab's environment selector. With the prompt box in the middle of the window, the entries are in the folder menu's **Environments** submenu. Selecting an entry starts a session there. Hovering over it and clicking the gear icon lets you edit it. For a local or SSH environment, **Edit environment** contains **Delete environment**. Cloud environments are removed by archiving them.